Readers who want the urgent items first find them in a Bottom line that counts the gaps needing action and names the top 3, placed just under the period, the feeds checked and the item total. Below it, 🔴 Always material entries each carry a recommendation to run policy-diff against the likely affected policy, 🟡 Review-worthy entries come next, and 📝 FYI lists only titles and links. A new last-check timestamp and a count of NPRMs (proposed rules) awaiting comment decisions, with a pointer to `/regulatory-legal:comments`, follow. This is the "Regulatory Feed Check — [date]" digest from reg-feed-watcher in Anthropic's claude-for-legal regulatory-legal plugin.